**Skill name collisions (MCP Skills extension)**

A name collision occurs when two skills available to a host carry the same `name`, the required frontmatter field in `SKILL.md`. The MCP Skills extension (`io.modelcontextprotocol/skills`) addresses this among its security considerations: hosts MUST prevent skills with the same name from silently replacing one another. The duty falls on the host application.